The saas-msa-review skill in Anthropic's claude-for-legal repository tells Claude to redline, meaning mark up the counterparty's contract draft, at the smallest possible granularity. In its words, "A redline is a negotiation artifact, not a rewrite." The skill describes wholesale clause replacement as aggressive: it makes the counterparty re-read the whole clause and discards the parts of their drafting that were fine. Surgical edits, such as striking a word, inserting a phrase or restructuring a subclause, signal specific asks and are faster to read, understand and accept.